**Must I hand-build a map for the text editor tool in a statically typed Claude SDK?**

*The JSON form is clear enough, but I work in Java and would prefer compile-time types. A colleague on another typed SDK has the same question.*

A typed option exists. The Java SDK for the Claude API exposes a builder class, `ToolTextEditor20250728`, in the package `com.anthropic.models.messages`, the same package that holds `ToolBash20250124` for the bash tool. The other statically typed SDKs name their text editor class by the same pattern, so your colleague should look for the similarly named class in their SDK and confirm its exact spelling there. The tool it declares is this one:

```json
{"type": "text_editor_20250728", "name": "str_replace_based_edit_tool"}
```

It takes no `input_schema`, and your application carries out each file operation.